**Participant tracking sheet**

A participant tracking sheet is a follow-up that Claude can design for an Excel program toolkit, connected to the toolkit's evaluation framework (its plan of indicators and data collection methods). The sheet has fields for intake data, training progress, certification completion, job placement details and retention milestones. It also includes dropdown menus for status tracking and automatic calculations that show progress toward outcome targets.